`tags` is an ordered list on each `results.jsonl` row in the `/claude-api build-eval` workflow for evaluating Claude apps. `tags[0]` is the primary grouping key, for example topic, task type or difficulty bucket, and becomes the section header in the eval table. Later entries render as chips (small labels) next to the prompt in both the eval and transcript views. Short labels needed to read a score, such as difficulty, source, user segment or language, go in `tags`. Sidecar data goes in `meta`, which is carried through but never rendered.